Pro, Max, and Ultra are the three Claude plans on which moving files to and from supported connected apps is switched on. A user on any of them can ask Claude to send a file to such an app or to save a file the app offers. The feature in question is connector file transfers, announced in the Claude changelog entry "Transfer files with connectors".